**Q: In the dependency map of Anthropic's close-management skill, bank reconciliation is one of the no-dependency tasks, isn't it? It's done on day one.**

It has dependencies. The close-management skill, in the finance plugin of Anthropic's knowledge-work-plugins repository, maps month-end close tasks into five levels. Bank reconciliation sits in Level 2, which depends on completion of Level 1, the tasks with no dependencies. The Level 2 tasks and their needs are:

- Bank reconciliation needs cash entries and the bank statement.
- Revenue recognition needs finalized billing/delivery data.
- Accounts receivable (AR) subledger reconciliation needs all revenue/cash entries.
- Accounts payable (AP) subledger reconciliation needs all AP entries/accruals.
- Foreign exchange (FX) revaluation needs all foreign currency entries posted.
- Remaining accrual journal entries need review of all source data.